Two colleagues disagree about a log-parsing agent on their k3s test rig. One says that allowing only a short list of hosts settles where its commands can send data; the other isn't sure. With self-hosted Claude Managed Agents on Kubernetes, the answer depends on the network plugin. Some plugins let pings bypass network policies, and kube-router in k3s is one of them.

On such a plugin, code in a sandbox pod can put data in a ping and send it to any address. The `egress.mode` value in `cma-values.yaml` makes no difference: `closed`, `gateway` (listed hosts only) and `publicInternet` are all affected. To find out, ping one sandbox pod from another. If it answers, drop echo requests on each sandbox node, at every boot, and repeat until the ping reports `100% packet loss`.